# Pairing session: rebuilding the request after a pause

Two developers are adding Resumable Messages (beta, header `resumption-2026-10-08`) to a Claude API client. A resuming request is the follow-up that sends the resumption token and the appended blocks to continue a turn.

**Mara:** Can I rebuild the body from our config each time?

**Ilya:** Only if almost all of it comes out identical. Beyond the token and the appended blocks, you may alter `max_tokens`, `stream`, `server_timeout_minutes`, `service_tier` and `thread`. The `thinking.block_binding` setting, the authorization tokens inside `mcp_servers`, and `cache_control` may change too.

**Mara:** All of `cache_control`?

**Ilya:** Not on a thread continue request. There the top-level value is fixed.

**Mara:** What about headers?

**Ilya:** The beta headers stay as they were. So do the user profile, the blocks that are already complete, and any field I didn't name. The exceptions are the latest `container` ID and whatever is documented for combining Resumable Messages with other features, or with refusals and fallback.

**Mara:** Our serializer sorts keys alphabetically when it reloads a saved body. The meaning is the same, so that should be harmless.

**Ilya:** It isn't. Keys in `tools` and `output_config` have to keep their order. JSON libraries and databases that reorder them can get you `resumption_request_changed`.

**Mara:** At least `thinking.block_binding` is safe, since it's on your list.

**Ilya:** It's allowed, with a condition. Changing a field like that can change which blocks Claude sees. When it does, and the token came from a `max_tokens` stop or from the server timeout, the request returns `resumption_request_changed` as well.

**Mara:** Then I'll keep the original body and edit only the permitted fields.